**`no_verdict` vs `unavailable` in Cowork logs: what's the difference?**

Both are values of `classifier_verdict` on the `tool_decision` event in Cowork's OpenTelemetry export (Team and Enterprise plans), sent by Claude Desktop 3.1623.0 and later. The attribute reports what happened with the classifier for Auto mode, which Cowork labels **Automatically approve**.

With `"no_verdict"`, the check runs but yields no usable verdict. With `"unavailable"`, the check can't run or can't finish, for example because the request to the classifier fails. Cowork denies the call in both cases.

The other two values are `"allow"`, meaning the classifier approves the call, and `"block"`, meaning it blocks the call. A check that fails partway through can also end as `"block"`.